Looping over tool calls one at a time makes an agent wait for the sum of their durations, even when a single Claude API response asked for all of them together. Requesting multiple independent tools in one response is known as parallel tool use, and its benefit depends on concurrent execution in the application and on code that leaves parallel calls enabled. An exception applies to a tool that changes something, such as one that issues a refund, or that must follow another step: these may still have to run in sequence.